**Tool use problems that Claude Code reports as request errors**

A duplicated `tool_use` ID or an orphaned `tool_result` in the conversation history can cause a 400 error in Claude Code, and so can concurrency issues in tool use. Claude Code gets model responses by calling the Claude API, and most runtime errors map to an underlying API error code. All three of these problems fall into the request errors category, with these exact messages:

```
API Error: 400 duplicate tool_use ID in conversation history
API Error: 400 orphaned tool_result in conversation history
API Error: 400 due to tool use concurrency issues
```